How much a wrong trust decision costs depends on containment, while checking a server beforehand (vetting) only makes such a decision less likely. Since no check can prove what a server will do, mitigations for third-party Model Context Protocol (MCP) servers running locally all follow one principle. Regard the server as untrusted code whose privileges are precisely those you grant, and keep the grant as small as you can.